Suppose an application built on the Claude API needs code to be run, has files to provide for that work, and wants to keep using the same container instead of starting over. The Claude Platform feature covering these needs is the code execution tool, which supports both uploading files and reusing containers.